Tool search is the mechanism Claude Code uses to load MCP tool definitions on demand. By default those definitions are deferred, so until Claude uses a specific tool, only the tool names and the server instructions consume space in the context window. MCP servers are the extensions that connect Claude Code to external services.